**Q: Bedrock application inference profile. Which rate does Claude Code report for it?**

Claude Code uses the `modelPricing` row of the model that the profile routes to, but only once it has resolved the profile to that model. (`modelPricing` is the managed setting, available from v2.1.242, whose `overrides` rows hold your contracted per-model rates.)

Resolution happens in one of two ways. The first is your `modelOverrides` map, the setting that pairs Anthropic model IDs with provider-specific IDs such as Amazon Bedrock inference profile ARNs. The second is the `bedrock:GetInferenceProfile` lookup. If either one shows that a profile routes to Opus 4.6, for example, Claude Code applies your `claude-opus-4-6` row to that profile.